# Runbook: Inspect, Branch, Link, and Verify on Each Mac

Use this runbook on any Mac that will run a self-hosted Claude Managed Agents worker (beta) with memory stores. It assumes `/System/Volumes/Data/mnt/memory` exists and is owned by the worker's user. The goal is a `/mnt` link, defined in `/etc/synthetic.conf`, that lets the worker reach `/mnt/memory`.

**Inspect.** Run `cat -et /etc/synthetic.conf`. Tabs appear as `^I` and line ends as `$`.

| What you see | Action |
|---|---|
| A line `mnt^ISystem/Volumes/Data/mnt$` | Add nothing and go to Link |
| Some other line starting with `mnt` | Stop, as something else already defines `/mnt` |
| A last line without `$` | Run the fix below, then add the line |
| No output, or `No such file or directory` | Add the line, which also creates a missing file |
| Anything else | Add the line |

Fix for an unterminated last line:

```bash
echo | sudo tee -a /etc/synthetic.conf
```

Adding the line, once only:

```bash
printf 'mnt\tSystem/Volumes/Data/mnt\n' | sudo tee -a /etc/synthetic.conf
```

**Link.** No restart is involved.

```bash
sudo /System/Library/Filesystems/apfs.fs/Contents/Resources/apfs.util -t
```

**Verify.** Run `ls -ld /mnt /mnt/memory`. Start the worker when the first line ends with `/mnt -> System/Volumes/Data/mnt` and the second shows the worker's user owning `/mnt/memory`.

**Scope.** Anthropic's test of this setup used macOS 26.7.1 and the `ant` CLI worker. A different directory can stand behind `/mnt` provided the `synthetic.conf` path is changed to match, but `/System/Volumes/Data/mnt` is the only location Anthropic has tested.